# Comparing deadlines and grace periods across asset types

Maintenance mechanics differ by jurisdiction and by kind of asset. The table sets out how the portfolio skill in Anthropic's `ip-legal` plugin (claude-for-legal repository) describes them. The skill treats dates computed from these rules as reference only, to be confirmed with the relevant registry.

| Asset | What falls due | After the deadline |
|---|---|---|
| US trademark | §8 Declaration of Use between the 5th and 6th anniversary of registration (§71 for Madrid designations); combined §8/§9 renewal at 10 years and every 10 years after | 6-month grace with surcharge for §8 and §9 |
| Madrid International trademark | 10-year term, renewable at WIPO | None stated |
| EUIPO trademark | Renewal every 10 years | 6-month grace with surcharge |
| US utility patent | Maintenance fees at 3.5, 7.5 and 11.5 years from grant | 6-month grace with surcharge, then potential revival by petition if the lapse was unintentional |
| US design patent | No maintenance fees | Not applicable |
| Domain | Annual or multi-year renewal, per registrar | Typically 30-day grace, then about 30 days of redemption at a high fee, then drop |

Several qualifications sit outside the table. The US trademark grace period covers the filings only, and the underlying use gets none. §15 Incontestability is available once a US mark has 5 years of continuous use. Countries designated in a Madrid registration may have their own use or declaration requirements, US §71 among them.

A US design patent runs 15 years from grant if its application was filed on or after May 13, 2015, and 14 years if filed earlier.

Domains have the shortest typical grace period in the table, and the skill warns that one that expires can be sniped within the hour.